Plant records describe a failed machine in too many different ways for keyword matching alone to catch every case. For that reason, the morning-plant-pulse skill in Anthropic's Claude for Manufacturing plugin does not stop at its word-based lockout list. Its compute engine, `pulse_compute.py`, writes one more line naming each remaining machine that is down and not already on that list, regardless of how its records are worded. That extra line is called `down`, and it sits under `lockout` in `pulse_model.json`.